Before approving more work from his phone, an open-source maintainer wants to see what Claude Code has changed on his laptop. On one day he sees his whole feature's changes, and on another only a couple of edits.

He is looking at the diff pane on a device connected through Remote Control, which links claude.ai/code or the Claude app to a local Claude Code session. When the session's directory is in a git repository, the pane shows his changes, and the scope depends on the branch:

- On a branch that split from the repository's default branch and has commits ahead of it, the pane shows the changes since the split, including uncommitted edits.
- If the repository has a remote named `origin` and he is on the default branch, or on a branch that isn't ahead of it, the pane shows only uncommitted changes.